Anthropic's guide on scaling agentic coding across an organization is a multi-chapter resource published on claude.com. Its stated subject is "How to transform your engineering organization with Claude Code, from pilot to production." Claude Code is the agentic coding tool that the guide is built around, and the guide shares best practices for rolling out agentic coding tools across an organization.